**Memory files outside the working directories in Claude Code**

With `permissions.blockReadsOutsideWorkingDirectories` turned on, Claude Code won't load a memory file whose resolved location lies outside the working directories. What counts is where the file resolves, so a link's target matters. The remedy is to relocate the file or that target into the working directories and then open a new session. In an interactive session, the conversation view reports the case with an `Instruction file not loaded` notice whose reason reads `it's read from outside your working directories, where reads are blocked`.